**This defect has happened before and I'd rather not advertise it. The redaction pass in `inspection-to-capa` strips that kind of thing from the customer version, doesn't it?**

It does not. The skill, from the Claude for Manufacturing plugin, says a recurrence stays in, because removing it is misrepresentation, not redaction.

Redaction covers other material. The internal 8D corrective-action report carries cost data, other customers' names, supplier identity and internal process detail, and the customer version must not. The pass is presented as a reviewable diff, never as a silent filter. Gate 2 comes after step 7, where the customer pack is produced, and nothing customer-facing leaves without review of that redaction diff.